**Standard attributes in Cowork OpenTelemetry events**

The standard attributes are the fields that Cowork attaches to the events it exports through OpenTelemetry (OTel) monitoring, which is available on Team and Enterprise plans. There are eight: `session.id` (unique session identifier), `organization.id` (organization UUID), `user.account_uuid` (the user's account UUID), `user.account_id`, `user.id`, `user.email`, `workspace.host_paths` and `terminal.type`. Four of them are account attributes: `organization.id`, `user.account_uuid`, `user.account_id` and `user.email`. Those four appear on first-party deployments only and are absent on third-party deployments.